Weeks of data gathering used to come before an AIG underwriter could even start a risk summary, Anthropic reports in its case study "Reinventing commercial underwriting." The same account says that each review can now begin with two things already generated by Claude: a curated risk summary and a full audit trail. They come from Underwriting by AIG Assist, which AIG created starting from the Claude 2.0 model.